**Whole container or single item: deciding what to archive**

Archiving in Claude Managed Agents (beta) secret storage begins with a question of scope, and it is its own action, separate from deletion. If the target is the container of Anthropic-managed secrets, called a vault, the request needs only the vault's ID and the operation is ArchiveVault. If the target is one secret in that vault, called a credential, the request also needs the credential's ID and the operation is ArchiveCredential.

```
POST /v1/vaults/{vault_id}/credentials/{credential_id}/archive
POST /v1/vaults/{vault_id}/archive
```